**Q: I set my Claude interface to Japanese, so I figure I have to flip it back to English every time I want to draft an English email. Kind of tedious. Any shortcut?**

A: You don't need to flip anything. The language setting in the Claude web and desktop apps doesn't limit which language you chat in. With the interface in Japanese, you can write your request in English and Claude will converse with you in English. Write in Japanese and the conversation happens in Japanese. Claude follows the language you use, and that holds for any language, including ones outside the 11 interface options. Leave the display language at whatever you find comfortable for menus.